A network administrator may ask which inbound firewall rules to add so that Claude can use a Model Context Protocol (MCP) server on the private network. There is a setup in which the answer is none, because the connections begin within the network and not outside it. That setup is an MCP tunnel, the feature that gives Claude a path to a private MCP server. You can use it with Claude Enterprise, or with Claude Platform, where it is in research preview.